**Choosing a border for a `Box` in a Claude Code mod**

A `Box` is one of the elements that a Claude Code mod returns from a `ui.render` hook. It gets a border from its `borderStyle` prop, written like `borderStyle: 'round'`. Ten names are valid. The descriptions below are what the terminal draws for each.

*For a light frame,* pick `'single'`, which has thin lines and square corners (`┌──┐`), or `'round'`, which has thin lines and rounded corners (`╭──╮`).

*For a heavier frame,* `'bold'` draws thick lines (`┏━━┓`) and `'double'` draws double lines on every side (`╔══╗`).

*To mix weights,* read the name as top and bottom first, sides second. `'singleDouble'` is thin on the top and bottom with double lines on the sides (`╓──╖`). `'doubleSingle'` reverses that, with double lines on the top and bottom and thin sides (`╒══╕`).

*For plain ASCII,* `'classic'` builds the frame from `+`, `-`, and `|`, so its top edge is `+--+`.

*To point at the content,* `'arrow'` draws arrows that aim into the `Box` (`↘↓↓↙`).

*For an open look,* `'dashed'` uses dashed lines (`╌╌`) and leaves the corners blank.

*To mark only the left edge,* `'quote'` runs a bar, `▎`, down the left side and fills the other three sides with blank cells.

Spelling has to match one of these ten names exactly. Any other value, such as the near miss `'rounded'`, leaves the `Box` with no border at all.